Clicking through ad manager screens to build campaigns, ad sets and individual ads takes up most of Elena's mornings at a skincare brand. She knows what she wants, more sales at a cost she can afford, and would rather just say so. Adspirer Social Ads, a Claude marketplace agent for Meta Ads (Facebook and Instagram) and TikTok Ads, creates campaigns through conversation instead of dashboards. Elena states an objective in plain words, and Adspirer turns it into well-structured campaigns, ad sets and ads. The listing's own example objective is "more purchases under a $30 CPA", where CPA is the cost per acquisition. The agent does not stop at setup; according to the listing, it keeps working after launch. New campaigns begin paused until Elena approves them.